**An intern who can look but not tear down**

A weather-data startup is onboarding an intern to document the environments its agents use. The lead developer wants the intern to browse them with no chance of editing or removing one by accident.

On Claude Models on Google Cloud (Anthropic managed), `roles/claude.viewer` fits. It holds the Google Cloud IAM permissions `environments.list` (`GET /v1/environments`) and `environments.get`, which `roles/claude.user` and `roles/claude.admin` also hold.

The four lifecycle permissions belong only to User and Admin:

- `environments.create` authorizes `POST /v1/environments`.
- `environments.update` authorizes `POST /v1/environments/{environment_id}`.
- `environments.archive` authorizes `POST /v1/environments/{environment_id}/archive`.
- `environments.delete` authorizes `DELETE /v1/environments/{environment_id}`.

If the intern calls any of those four routes, Google Cloud returns an HTTP 403 error. The lead grants Viewer on the Google Cloud project and keeps `roles/claude.user` for the engineers who create and retire environments.